# Decision guide: which stream idle timeout for your Claude apps gateway upstream?

`CLAUDE_STREAM_IDLE_TIMEOUT_MS` controls how long Claude Code tolerates an idle stream while Claude thinks. One value buys different amounts of time depending on the upstream that the Claude apps gateway forwards the model's requests to, so identify the upstream before picking a number.

**Is `provider: anthropic` the model's only upstream?** The telltale proxy log is one or two requests of roughly 20 minutes and then `502` or `504` errors. Raise the variable in a gateway policy and leave `timeouts.upstream_ttfb_ms` alone.

**Is the upstream something other than `provider: anthropic`?** Here the log shows one or two requests of roughly 12.5 minutes and then a run of `504` errors. A stream can live on pings alone for the value plus about 7.5 minutes.

| Value | Upstream other than `provider: anthropic` | `provider: anthropic` as only upstream |
| - | - | - |
| Default | About 12.5 minutes | About 20 minutes |
| `900000` | About 22.5 minutes | About 30 minutes |
| `1800000` | About 37.5 minutes | About 45 minutes |

**Do you know your longest thinking pause?** If so, take the value whose time in your column covers it. A 25-minute pause fits `900000` on the Anthropic API upstream but needs `1800000` on another upstream, where `900000` ends at about 22.5 minutes. If the pause length is unknown, `1800000` is the value to start with.

Before changing anything, confirm the cause by reproducing the failure with `claude --debug-file ./claude-debug.txt` and looking for `Stream idle timeout - no chunks received`. Then deliver the value in a gateway policy.